**I was told that attaching a customer-managed key re-encrypts everything a Claude Platform workspace already holds. True?**

That's mistaken. Data already stored in the workspace stays under Anthropic's key, even after you attach a customer-managed encryption key (CMEK). For this reason a new workspace is the recommended target: it has no earlier data sitting under Anthropic's key. New or old, the workspace must be one that retains data. Settle the choice before you make the Admin API attach call, which is `client.organization.workspaces.update("<workspace-id>", external_key_id="ekey_<id>")` in the Python SDK, because attaching can't be undone and Anthropic can't recover the protected data if the key is deleted.